**Who attested, when, and what they wrote**

An attestation from the Claude Compliance API's security posture endpoint records a time, a person and a note. The time is the date-time `attested_at`. The note, `comment`, is the last saved text (up to 2,000 characters, possibly retaining an earlier administrator's words) and appears only if `comments_status` is `available`. The person may be hidden: the account was deleted, the organization does not have showing attesters enabled, Anthropic is withholding attesters for all organizations, or `comments_status` is `not_permitted`. Otherwise a `user_actor` object with a `user_`-prefixed `user_id` fills `attested_by`.